A contributor with both a refactor and a new feature for Anthropic's Computer Use Demo has to open two Pull Requests, because each major change needs its own. Whether either one is accepted is up to the maintainers alone, and the same holds for documentation edits that reach beyond correctness. Fixing a bug or correcting an error in the docs is different: such changes are always welcome. These rules make up the Contribution Policy in `computer-use-demo/CONTRIBUTING.md` of the `anthropics/claude-quickstarts` repository.